**Code Review for Claude Code: severity levels**

Code Review for Claude Code (Team and Enterprise plans, not available with zero data retention) tags every finding on a GitHub pull request (PR) with one of three severity levels:

- 🔴 **Normal:** a bug that should be fixed before merging.
- 🟡 **Nit:** a minor issue, worth fixing but not blocking.
- 🟣 **Pre-existing:** a bug that exists in the codebase but wasn't introduced by this PR.